**Q: Republishing a Claude Code artifact overwrites the old one for good, right?**

No, earlier versions are recoverable. An artifact is the live web page that Claude Code builds from a session's work, and every publish creates a new version of it at the same link. Version history lets you restore at any time, so a republish that you don't want can be rolled back without the address changing for the people you shared it with. For keeping track of multiple pages, there is also a gallery, where you can browse and manage all the artifacts you've made.